**Review comments: a Python job that collects project tags**

A pull request adds tag collection to a Claude Enterprise job built on the Compliance API. Tags are key-value pairs, such as `{"cost_code": "CC-4410"}`. In this excerpt, `projects` holds the entries from one List projects page.

```python
for project in projects:
    if project["updated_at"] > last_run:
        tags = project.get("tags")
        if tags is None:
            tags = {}
        save(project["id"], tags)
```

**Comment 1: wrong endpoint.** List projects returns no tags, so this loop saves an empty object for every project. Call Get project details for each project and read `tags` from that response.

**Comment 2: the `None` branch hides the bug.** In Get project details, `tags` is never `null`. You get `{}` in cases such as a deleted project or an organization that isn't eligible for tags. When the API can't read the tags, the request fails with a 503 error, so handle that status and don't store an empty result in its place.

**Comment 3: the `updated_at` filter can skip changes.** Editing a tag might leave the project's `updated_at` as it was. Watch the Activity Feed for `claude_project_tags_updated`. That activity names only the IDs of the tag keys that changed, with no key text and no values, so fetch the project's details again to see the current `tags`.

**Comment 4: one page isn't the whole list.** Send the opaque `next_page` token back as the `page` query parameter and continue until `has_more` is `false`. A page shorter than `limit`, or an empty one, doesn't mean that you're finished. The `first_id`/`last_id` cursor logic from our chat job doesn't apply to project lists.